One way to give teammates the Claude plugin you customized is to send it to them directly. Every customize session finishes with a packaged file suited to that purpose, and each recipient brings it in from the plugins page by choosing **Add**, then **Upload plugin**. The file being passed around has the `.plugin` extension.